`PostModelSwitch` is the TypeScript Agent SDK hook event that fires after the session's model changes. Its `hookSpecificOutput` has a single optional field besides `hookEventName`, the string `additionalContext`. Text returned in that field reaches the model together with the next request that the new model serves.

```typescript
const output: SyncHookJSONOutput = {
  hookSpecificOutput: {
    hookEventName: "PostModelSwitch",
    additionalContext: "...",
  },
};
```